**clinical-note-extract: Step 1**

The clinical-note-extract skill, part of the healthcare plugin in Anthropic's GitHub repository anthropics/healthcare, performs structured extraction from clinical notes. Its first step, "Define the extraction schema," takes what the user asked for and turns it into a precise schema object, a list of the variables to pull from each note, which Step 2 then executes against. The schema is deliberately small, and most fields need nothing beyond a description.